**Q: I've stayed on default tool streaming in the Claude API, with no special flags. If Claude writes malformed arguments, what happens to them?**

The Anthropic API's validation catches the error. In default mode, without fine-grained tool calling (the option that switches validation off), each top-level key-value pair in the tool arguments is validated before it is sent to you. Something invalid like `"word_count": undefined` is detected at that stage.

Be aware of a side effect: the API may wrap the problematic values in strings. The result might not match the schema you expected, so a value can reach your code as a string where your tool definition called for another type.